A legal team that needs to see where a contract departs from its negotiation playbook, get redlines for it, and understand the business impact can have Claude do all three with a ready-made skill. That skill is `/review-contract`. It ships in the Legal plugin for in-house legal teams, which must be added before the skill can be called from a chat.